Getting from a finished `main.tf` to live Claude Platform resources means signing in, supplying the organization ID, installing the provider, previewing the changes and applying them, in that order.

```bash
ant auth login
export TF_VAR_organization_id="00000000-0000-0000-0000-000000000000"

terraform init
terraform plan
terraform apply
```

The all-zero value stands in for your real organization ID. Unless `ANTHROPIC_API_KEY` or `ANTHROPIC_AUTH_TOKEN` is exported in the shell, the beta Anthropic Terraform provider takes its credentials from a profile. That profile is a named configuration file, written by the first command, `ant auth login`.